**Spotting the promotion of an auto-provisioned Claude Code agent**

An auto-provisioned Claude Code agent becomes a configured agent in one of two ways: an update request targets it, or an agent proxy profile is bound to it. The Compliance API (`GET /v1/compliance/activities`) reports this promotion even when no configuration field was supplied, because the first administrator action on such an agent changes its state durably. The event arrives as a `ccr_agent_updated` activity. The marker to look for is the entry "is_virtual" in `updated_fields`, which can be the array's only element:

```json
"updated_fields": ["is_virtual"]
```